To nest work, schedule it and track time, the issue record in the Canopy project management specification uses a handful of fields. Sub-tasks reach their parent issue through `parentId`, while Stories, Tasks and Bugs reach an epic through `epicId`; both can be left unset. Sprint membership is stored in an optional `sprintId`, and manual position in a column or the backlog in `sortOrder`. Estimated and logged work go into `timeEstimate` and `timeSpent`, measured in minutes. The specification is prompts/canopy/BUILD_PLAN.md in Anthropic's archived repository anthropics/riv2025-long-horizon-coding-agent-demo.